**A leftover managed setting blocks the Enterprise Admin Console**

One Claude Code managed setting left behind during removal is enough for a computer to keep ignoring the Enterprise Admin Console. A developer who signs in there sees `Signed in to the organization` along with `The organization's settings won't apply on this computer, because the computer's own managed settings take priority.` The developer's own Claude login or API key can also stop working until the administrator finishes the removal or the developer runs:

```bash
claude auth logout
```